**Is one long-lived Chromium container enough for all my users' Claude browser sessions? It runs as root with my home directory mounted, for convenience.**

No, and several parts of that setup should change. With the browser toolset in the Claude Python or TypeScript SDK (beta), each session gets its own dedicated container or VM with minimal privileges. Inside it:

- The browser runs as a non-root user, with a read-only root filesystem if the browser allows that.
- The only host mounts are the upload and download directories you configured, if you configured any. Your home directory doesn't qualify.
- The environment holds no credentials.
- The browser profile is fresh at the start.
- No filesystem is shared with any other tool that Claude can call.